`PROJECT_ROOT` is an environment variable that was not set in the subprocess environment of Anthropic's archived riv2025-long-horizon-coding-agent-demo. A code fix was applied to `bedrock_entrypoint.py`:

```python
env['PROJECT_ROOT'] = '/app'
```

LEARNINGS.md treats that change as incomplete. It says the root fix still needed is to make this the default behavior in `claude_code.py`, so that `bedrock_entrypoint.py` is no longer required to set the variable explicitly.